**Selecting many Salesforce fields without `*`**

Anyone who wants to look at a whole group of an object's fields in Salesforce cannot write `*` in the field list, since SOQL does not support it. The substitutes, meant only for exploration, come with a condition. Asking for all fields or for the custom ones works only when the results are bounded to at most 200 rows, by `LIMIT 200` or by an `Id IN (...)` list, while asking for the standard fields carries no row cap of that kind. Anthropic's claude-tag-plugins salesforce plugin names them `FIELDS(ALL)`, `FIELDS(CUSTOM)` and `FIELDS(STANDARD)`.

```
SELECT FIELDS(CUSTOM) FROM Account LIMIT 200
```